**The status bar in Claude Code says accept edits is on, yet I keep getting permission prompts. What still triggers them?**

The `acceptEdits` permission mode auto-approves file edits and the commands `mkdir`, `touch`, `rm`, `rmdir`, `mv`, `cp`, and `sed` within a limited scope. Cases that can still prompt on your computer include:

* A path outside both your working directory and `additionalDirectories`
* A write to a protected path
* An `rm` or `rmdir` that Claude Code recognizes as a critical-path removal
* `touch` with more than plain file paths, such as an option or glob
* Any other Bash command that isn't in the built-in read-only set

If Claude is running shell commands outside those filesystem commands, the last item is a likely cause.